Hana is building a settings page for a marketing team, with a card for each of Claude's built-in document abilities. Her listing call gives IDs and titles, but each card also needs a sentence on what the ability does, and she has been typing those herself.

These are Claude Skills (beta packages of instructions, code and resources), and each version has details that include `name` and `description`. The Claude Cookbook Skills tutorial of October 14, 2025 fetches them in the Anthropic Python SDK with `beta.skills.versions.retrieve`, on a client sending the `anthropic-beta: skills-2025-10-02` header:

```python
client = Anthropic(
    api_key=API_KEY, default_headers={"anthropic-beta": "skills-2025-10-02"}
)
for skill in client.beta.skills.list(source="anthropic").data:
    version_info = client.beta.skills.versions.retrieve(
        skill_id=skill.id, version=skill.latest_version
    )
    print(version_info.name, version_info.description)
```

The tutorial wraps the retrieve call in `try`/`except` so that one failed lookup does not stop the loop.